Dana maintains the backend of a recipe app, which calls Claude from fourteen different places. She wants to see what goes out and what comes back each time, and so far she has pasted a print statement above and below every call. New calls keep slipping through without them.

The Anthropic SDK has a hook for this, called middleware (it is also known as an interceptor). The hook runs your code at two moments: before the HTTP client sends a request, and after the HTTP client receives the response. Dana can write her logging once and register it when she creates the client. In the Python SDK:

```python
from anthropic import Anthropic

def logging_middleware(request, call_next):
    print(f"-> {request.method} {request.url}")
    response = call_next(request)
    print(f"<- {response.status_code}")
    return response

client = Anthropic(middleware=[logging_middleware])
```

Calls made through that client now run the function without any per-call prints.